**Q: Is Claude Tag channels-only, or can I message Claude directly in Slack?**

Both are possible. Claude Tag puts Claude in your team's Slack workspace as a member, and you can work with it in three places:

- **A DM** is between you and Claude.
- **A public channel** is open to anyone on the team.
- **A private channel** is for a specific group.

In a channel, Claude has to be added first, by you, a teammate or an admin, and everyone in that channel can see and join the exchange. Claude itself is the same in all three places, though who can join, what Claude can reach and where it keeps what it learns differ.